Lucía, a data analyst at a retailer on Claude Enterprise, loads a list of the company's Plugin collections into a reporting tool. Her import loops over the response as though it were a bare list and ends up with two odd rows instead of real records.

The cause is the response shape. A successful (200) response from List Plugin Marketplaces (`GET /v1/organizations/plugin_marketplaces`, in the Claude Plugins API) is a JSON object with two top-level fields. `data` is the array of plugin marketplace objects, the places where Plugins live. `next_page` is a pagination token or null. Lucía should iterate over `data` and send any `next_page` token back as the `page` query parameter.

The Plugins API is limited to Claude Enterprise organizations; Claude Platform (Claude Console) organizations and those with HIPAA readiness enabled cannot use it.